**Briefing: where the privacy-legal setup defers to people and to facts**

The `cold-start-interview` skill, which sets up the privacy-legal plugin in Anthropic's claude-for-legal repository, marks the limits of the tool at several points.

**Legal judgment.** The notice given to non-lawyers is explicitly described as not being a disclaimer. The skill presents it as the plugin knowing what it does well (research, organization, structure) and what a tool can't supply, which is licensed legal judgment about the user's specific situation. In the script's words, "A few hours of a lawyer's time at the right moment is usually cheaper than the mistake."

**Finding counsel.** Users who lack regular attorney access are told that their professional regulator's referral service is the fastest place to start. That is the SRA or Bar Standards Board for England & Wales; the Law Society for Scotland, Northern Ireland, Ireland, Canada and Australia; the state bar for the US; or the jurisdiction's equivalent. Many of these, the skill says, offer free or low-cost initial consultations. Legal aid organizations are suggested for individuals, while law school clinics and SCORE mentors are suggested for small businesses.

**Supervision.** A government, legal aid or clinic practice is routed toward a supervision model. Claude is to ask about the supervising attorney, the mechanics of reviewing data protection impact assessments and responses to data subject access requests, who signs off before anything is communicated externally, and what restrictions apply to the user's practice.

**The template's categories.** For tribal court, military justice, maritime, international arbitration, public international law, amicus-only, academic consulting, pro bono panel or similar work, the profile is built from a free-form description, with fields flagged as filled, adapted or left empty as inapplicable. The stated reason: "A profile built from a forced fit is worse than a sparse profile built from what's actually true."